**My MCP server is slow to start. Did Claude Code ever get a way to change how long it waits?**

Yes. Claude Code 0.2.41, released April 2, 2025, made the startup timeout for MCP servers configurable through an environment variable named `MCP_TIMEOUT`. MCP (Model Context Protocol) is the open standard that these servers use to work with Claude Code, and the startup timeout is the time limit applied while a server starts.

The control was introduced as an environment variable, so the name to look for is `MCP_TIMEOUT`. The same 0.2.41 release also stopped MCP server startup from blocking the app's own startup. To see which Claude Code version you have installed, run:

```
claude --version
```